**Does customizing a channel cut it off from its workspace?**

No. Storing one value on a Slack channel doesn't detach the channel from broader levels, so there is no need to copy the workspace's other values down. A workspace can have Claude switched off and a model chosen, while one of its channels switches Claude on and still runs the workspace's model. This is setting-by-setting inheritance, here involving `enabled` and `model`, in the Claude Tag API, a beta that only Claude Enterprise organizations can use.